Downloading an attachment or document from a Claude Enterprise chat takes a second Compliance API call, because Get chat messages lists these items as entries in arrays. The array that an entry came from decides which content endpoint to call. Items in `files` and in `generated_files` are requested by their `id`. Artifacts, which can have several revisions under one `id`, are requested by `version_id`.